A podcast producer's co-host renames herself on Discord every few weeks. The producer worries that each new name will lock her out of their bot, or that he will have to keep updating a list.

The Claude Code Discord plugin, part of Anthropic's claude-plugins-official repository, does not track usernames. Its allowlist stores snowflakes, the permanent numeric IDs by which Discord identifies users, such as `184695080709324800`. A username can be changed, and a snowflake cannot, so the co-host's entry survives every rename.

If she is approved through pairing, where an unknown sender gets a code that the owner confirms, the ID is captured automatically. The producer can also add or remove a user by hand:

```
/discord:access allow 184695080709324800
/discord:access remove 184695080709324800
```